Some connections from Claude Code's self-hosted Agent Proxy can pass through a corporate egress proxy. They are the HTTPS calls that the proxy makes on its own behalf, to the Anthropic API, to AWS, and to Google Cloud for its cloud identity and Secret Manager, along with the GitHub traffic it relays. Anthropic API calls that it forwards for runners and sessions are not in this group and go direct. The calls that are in the group respect the environment variables `HTTPS_PROXY` and `NO_PROXY`.